Flipsnack is a platform for creating, publishing and sharing digital flipbooks. Catalogs, magazines, brochures and reports are examples of the flipbooks made on it. The platform has a connector in the Claude marketplace, which lets a user work from Claude with the flipbook collections in their Flipsnack account, provided that the user has admin access to a Flipsnack workspace on a paid plan.